When spend is measured per success and not per try, the ordering on Anthropic's 134-task repository coding benchmark (Claude Managed Agents, October 2026) ran from $6.63 USD down to $2.92 USD. The top figure belonged to Claude Opus 5.5 on its own at `medium` effort, which passed 72.1% of attempts. Adding Claude Haiku 5.5 subagents under that `medium` orchestrator brought it to $4.86 USD, or $4.81 USD with a delegation prompt. The bottom figure came from the setup that failed most often, with 63.0% passed: Claude Opus 5.5 alone at `low`.